Helping Claude create classroom materials that rest on academic standards and follow best practices from learning science research was the aim of a collaboration behind the K-12 teacher skills in Claude for Teachers. The README of anthropics/k12-teacher-skills says that, where noted, materials in that repository were co-developed by the two collaborators, Anthropic and Learning Commons.